**One Monday with Field monitor: a timeline of a scheduled Claude Managed Agents run**

At 9:00 on Monday, Los Angeles time, the weekly job of the Field monitor quickstart comes due. Field monitor is a Claude Managed Agents template, listed under the key `field-monitor`, that scans software blogs for a topic and produces a weekly brief on what changed. The timing comes from a cron schedule in its deployment file:

```yaml
schedule:
  type: cron
  expression: "0 9 * * 1"
  timezone: America/Los_Angeles
```

**The opening message.** The run begins with the one event listed under the deployment's `initial_events`. It is a `user.message` carrying a single `text` block: "Run your scan for the past 7 days and write this week's digest."

**The search.** The agent's instructions work from a topic and a lookback window, meaning the span of recent days to cover, which defaults to 7. The agent is told to look for matching posts in that window on arXiv, Hacker News, lobste.rs and high-signal blogs: OpenAI, Anthropic, DeepMind and the well-known substacks.

**The grouping.** Posts are to be sorted by theme rather than by where they were published, and each cluster is named for its claim or shift. Every cluster gets one paragraph of synthesis, its 2-3 strongest sources, and a "so what" line saying whether a builder should work differently today or whether the finding is lab-only.

**The people list.** Apart from the clusters, the agent names the authors whose posts drove the most discussion in the window, judged by HN points, citations and RT velocity. The prompt calls this the "who to follow" delta.

**The delivery.** In the last step, the agent writes a dated digest page to Notion under the team's field-watch database.